**The cloud platform's role in user profile setup**

A cloud platform that offers Claude, such as Amazon Bedrock, Microsoft Foundry or Claude Platform on AWS, shapes how you set up user profiles, whose IDs attribute requests to end customers. It settles three things: the organization in which the profiles live, whatever has to be linked to that organization beforehand, and the spot in each request that holds the ID. On Amazon Bedrock, for example, you link AWS accounts first and send the ID in the request body.